A software architect is planning an AI product and does not want it locked to one model. She also needs her team to be able to change instructions and try new data sources without rebuilding everything, and she wonders what such flexibility costs.

Law&Company's experience with SuperLawyer, its Claude-powered legal assistant in South Korea, is recorded in Anthropic's case study. Law&Company built a flexible architecture that could accommodate various AI models, allow easy updates to system prompts (the standing instructions given to the model), and support experiments with different data implementations. Developing that initial architecture required significant effort. Implementing Claude inside the framework, however, proved straightforward. At the time of the case study, the team was continuing to fine-tune Claude's system prompts to meet its own performance standards.